Priya writes desktop software for a corporate training firm. Instructors want the company's Windows app to split a large online class into small discussion groups, and she is looking for worked C++ code to start from.

Anthropic's knowledge-work-plugins repository on GitHub contains a partner-built Zoom plugin, a Claude plugin for planning, building and debugging Zoom integrations. Its meeting-sdk skill has a Windows folder with a breakout rooms example guide, stored at this path:

```
partner-built/zoom-plugin/skills/meeting-sdk/windows/examples/breakout-rooms.md
```

The guide shows how to manage breakout rooms in the Zoom Windows Meeting SDK, with its examples written in C++. It begins by explaining the five roles that control breakout rooms. Its first step then sets up a listener class that receives those roles through callbacks, which gives Priya a concrete place to begin.